**Claude for Financial Services: What It Is and How It Reaches Data**

Claude for Financial Services is Anthropic's solution for financial professionals who analyze markets, conduct research and make investment decisions. It includes Claude Enterprise, along with specialized capabilities for financial analysis, and it puts essential data sources behind one unified interface. The product is built for research and analysis, not investment advice.

Gathering data by hand carries a risk of error. An analyst who collects figures manually moves among many browser tabs and may have trouble confirming where a number originated. Claude for Financial Services connects Claude to the data sources and tools that such professionals use every day. The tab juggling is no longer necessary, source verification improves, and the risk of mistakes from manual data gathering falls.

The link to outside data runs through Model Context Protocol (MCP) connectors. A connector attaches Claude directly to a financial data provider. The user then asks a question in natural language, and the response arrives with source citations.

Two providers show what the connectors supply:

- **Daloopa** delivers high-quality fundamentals and KPIs (key performance indicators) drawn from SEC filings.
- **S&P Global** opens access to Capital IQ Financials, earnings call transcripts and more.

A question about a KPI reported in an SEC filing therefore points toward Daloopa, while a question about what was said on an earnings call points toward S&P Global. Using either connector requires a valid license for that provider in addition to Claude for Financial Services itself.